Before signing a batch of new customers, Dev wants to know whether the automated processes behind his tutoring platform will hold up under more volume. They seem fine while he is watching them. To pressure-test whether existing systems are ready to scale, Anthropic's Founder's Playbook for AI-native startups suggests two steps: use Claude to map the current workflows, then ask it what happens to each one when the founder is away for a week. Any workflow that stalls shows where handoff criteria, escalation paths or exception handling still need tightening. The playbook says Claude can help analyze those failure points and recommend fixes. With that analysis, Dev can update or replace his Claude Cowork automations, which handle day-to-day operational tasks, wherever they fall short.